**When a sandbox startup failure can fail the request**

A request can fail because the sandbox never started when the session has neither an S3 resource nor an S3 skills folder. In that situation the call may wait for the sandbox before it returns. Two calls in Anthropic's beta API behave like this: Create Session (`POST /anthropic/v1/sessions`) when it carries `initial_events`, and Send Events (`POST /anthropic/v1/sessions/{session_id}/events`).